To manage Workload Identity Federation from a terminal as a Claude organization admin, start with the latest `ant` CLI and stay in one shell for both sign-in and requests. Note which profile has the asterisk so you can return to it. Then remove the API key variable, since a key that is still set gets used by the SDK and CLI instead of the token. Finally sign in and export the `org:admin` token as `ANTHROPIC_AUTH_TOKEN`:

```bash
ant profile list
unset ANTHROPIC_API_KEY
ant auth login --profile admin --admin
export ANTHROPIC_AUTH_TOKEN=$(ant auth print-credentials \
  --profile admin --access-token)
```